**Q: I do a lot of API work in Postman and I've started using Claude Code. Is there an official-looking way to connect the two, and what does it run on underneath?**

Yes. The Claude plugin marketplace on claude.com lists a plugin named Postman, which the listing describes as providing "Full API lifecycle management for Claude Code." Under the hood, it is powered by the Postman MCP Server. The plugin's scope, in the listing's words, is the whole lifecycle of an API and not a single step of it, and Claude Code is the product it is built for. The Postman plugin's marketplace page also links to the plugin's source, so you can look at it before installing.